**Managed Agents components by location**

Claude Managed Agents (beta) spreads its parts across more than one place. These parts are on Anthropic's servers:

- the agent loop
- the `web_search` tool
- the `web_fetch` tool
- session history, until you delete the session

Custom tools are located elsewhere: your own application runs them. Neither group executes in the sandbox, which is where `bash` and the file tools run.